Checking the hashing step of PKCE (Proof Key for Code Exchange) takes a verifier whose challenge is already known. In the PKCE guide of the partner-built Zoom plugin, from Anthropic's knowledge-work-plugins GitHub repository, the verifier `dBjftJeZ4CVP-mB92K27uhbUJU1p1r_wW1gFWFOEjXk` should produce the challenge `E9Melhoa2OwvFrEMTJguCHaoeK1t8URWbuGJSstw-cM` under the S256 (SHA256) method, so comparing the computed and expected strings should give `true`. The computation relies on the Node.js `crypto` module, with a `sha256` hash digested as `base64url`.

```javascript
const computed_challenge = crypto
  .createHash('sha256')
  .update(verifier)
  .digest('base64url');
```